A senior banker asks an analyst whether a sale process is keeping to schedule. The analyst's spreadsheet holds one date per checkpoint, overwritten whenever plans move, so nobody can tell what was planned from what happened.

The milestone table in the deal-tracker skill, part of the investment-banking plugin in Anthropic's anthropics/financial-services repository, keeps the two apart. Every milestone has four fields beside its name:

| Milestone | Target Date | Actual Date | Status | Notes |
|---|---|---|---|---|
| Data room opened | | | | |

Target Date holds the plan and Actual Date holds the outcome. Status takes one of four values: On Track, At Risk, Delayed or Complete. Notes carries any comment. With this layout, the analyst can answer the schedule question by reading down the Status column and comparing the two dates on each row.